**Adding an MCP server to a directory-deployed plugin**

To give an organization plugin in Claude Desktop on 3P its own MCP server, such as an internal search server at `https://mcp.example.corp`, declare the server under a name inside an `mcpServers` object:

```json
{
  "mcpServers": {
    "internal-search": { "type": "http", "url": "https://mcp.example.corp", "oauth": true }
  }
}
```

Here the name is `internal-search`, the type is `http`, and `oauth` is `true`. For a plugin deployed through the system-wide `org-plugins/` directory, this JSON belongs in the plugin folder's `.mcp.json` file.